**`go install` finished, but typing `ant` finds nothing**

When `go install github.com/anthropics/anthropic-cli/v2/cmd/ant@latest` completes and the shell still cannot locate Anthropic's CLI for the Claude API, check whether `PATH` includes the folder that received the binary. If the folder is absent, add it:

```bash
export PATH="$PATH:$(go env GOPATH)/bin"
```

The Go install route, which needs Go 1.26.11 or later, puts the `ant` binary in the `bin` directory under your Go path, written `$(go env GOPATH)/bin`.